The integration-management skill, a post-closing M&A tracker in the corporate-legal plugin of Anthropic's claude-for-legal repository, sets five standard Day 90 items for legal to own. Two are critical: the Required Consents deadline, by which all Required Consents must be obtained or escalated, and resolution of Tier 3 change of control contracts. The consents item takes its deadline from `pa_dates.required_consents_deadline`. Three are high priority: the entity rationalization recommendation (keep separate, merge or dissolve), benefits plan assumption or termination documentation, and a secondary push on outstanding consents.